# Decision guide: guidance or enforcement in Claude Code?

Before writing a rule for Claude Code, decide whether it is advice that Claude should read or a limit that must hold regardless of what Claude does.

**The rule describes the whole repository.** Put it in the project's `CLAUDE.md`. That file enters context at session start and is intended for conventions, frequently used commands and notes on architecture. Claude reads it as guidance.

**The rule concerns one topic or only certain files.** Give it a file in `.claude/rules/`, the directory for project instructions divided by topic. A rule file that has no `paths:` frontmatter loads at the start of the session. Adding `paths:` frontmatter makes the rule load on demand, for the files that match. Rules have the same status as `CLAUDE.md`: Claude Code does not enforce them.

**The rule must always hold.** Use `settings.json`, whose contents Claude Code applies directly. Permissions determine which commands and tools Claude can use, and hooks run your own scripts at specific points in a session. Both take effect whether or not Claude follows them.

**The rule is about who may start a skill.** A skill is a folder containing a `SKILL.md` file, and by default you and Claude can both invoke it. Its frontmatter changes that. With `disable-model-invocation: true`, Claude cannot launch a skill such as `/deploy` on its own. With `user-invocable: false`, Claude is the only one that can invoke it.